**Sample status messages for low-signal rounds**

An agent running an eval hill-climb on a Claude-powered app (change, rerun the fixed eval, keep or revert) sends the user one short update per round. The hard updates involve the noise floor, the size of effect below which the eval cannot separate a change from chance. The numbers here are illustrative.

**The user asked for a fix by name**

> Running the greeting change you requested as v3. I expect it to move the score by under a point, and the noise floor is about ±3, so the result may not tell us whether it helped.

A fix the user named gets its round regardless, and the message flags the expectation.

**The agent had a small idea of its own**

> I dropped my planned tweak to the closing sentence. Its effect would be too small for this eval to detect.

The bar is the same for hand-written changes and for those an analyzer subagent proposes: a round goes only to a change the eval can see. Below the floor, keeping or reverting is close to a coin toss.

**Nothing is big enough**

> No single failure behavior loses enough to clear the ±3 floor, so I'm treating this as a stall and categorizing the failures now. More reps or more cases would lower the floor. Do you want either?

Padding a change until it looks measurable is the wrong move here. The offer goes to the user because the eval set and the budget do not change without their approval.